**Why the first turn also needs the opt-in**

A fingerprint is stored only for Claude API requests that include the `diagnostics` object, so any turn sent without the object leaves no fingerprint behind. For that reason Anthropic tells developers to include it on each Messages request in a conversation, the opening one as well. That opening request carries a null value for `previous_message_id`:

```json
"previous_message_id": null
```

This rule belongs to cache diagnostics, the feature that shows why a prompt cache missed by comparing consecutive requests.